**Identifying errors and reading stop information in Ruby**

Telling one API failure from another in a uniform way is the purpose of the `.type` field that the Anthropic Ruby SDK put on `APIStatusError` in release 1.26.0, dated 2026-03-31. On the response side, structured stop information reached message responses as `stop_details` with release 1.27.0, dated 2026-04-01. Ruby code that reads both fields needs anthropic-sdk-ruby 1.27.0 or later.